# Worked example: one analyst's week in Claude Code and Excel

A team lead in a Claude Enterprise organization wants a weekly view of each person's Claude Code output and Office activity. The List User Activity endpoint of the Claude API provides both, given a key with the `read:analytics` scope. This request covers June 1 through June 7, 2026, because `ending_date` is exclusive:

```bash
curl -G https://api.anthropic.com/v1/organizations/analytics/users \
    -H 'anthropic-version: 2026-10-21' \
    -H "Authorization: Bearer $ANTHROPIC_API_KEY" \
    -d 'starting_date=2026-06-01' -d 'ending_date=2026-06-08' |
jq '.data[] | {
  email: .user.email_address,
  commits: .claude_code_metrics.core_metrics.commit_count,
  added: .claude_code_metrics.core_metrics.lines_of_code.added_count,
  edits: .claude_code_metrics.tool_actions.edit_tool,
  excel_messages: .office_metrics.excel.message_count,
  last_active: .last_activity_date
}'
```

Claude Code data comes in two parts. Besides `commit_count` and `lines_of_code` (with `added_count` and `removed_count`), `core_metrics` offers `pull_request_count`, `distinct_session_count` and `artifacts_created_count`. The `tool_actions` object pairs an `accepted_count` with a `rejected_count` for each of `edit_tool`, `write_tool`, `notebook_edit_tool` and `multi_edit_tool`. If `edit_tool` showed 18 accepted and 2 rejected, the lead could compute 18 of 20, or 90 percent accepted.

Swapping `excel` for `word`, `powerpoint` or `outlook` works without other changes, since the four objects in `office_metrics` share one shape: `message_count`, `distinct_session_count`, `skills_used_count`, `distinct_skills_used_count`, `connectors_used_count` and `distinct_connectors_used_count`.

Suppose the analyst worked on June 2 and June 4, then again on June 8. The range request would give `last_activity_date` as `2026-06-04`, because June 8 falls outside the window, and no result can precede June 1. A single-day request with `date=2026-06-02` would report `2026-06-02`, the requested date.